How many retries a refused Claude request gets under the fallback credit beta (`fallback-credit-2026-07-01`) depends on what the refused response contains. With a token, no explicit `false` flag and no server tool activity, all three are queued: the continuation, the original request with the token, and the original request without it. No token means the first two disappear. An explicit `false` flag drops only the continuation, while server tool activity drops only the tokenless resend. The values to read are `stop_details.fallback_credit_token`, `stop_details.fallback_has_prefill_claim`, and any `server_tool_use` or `mcp_tool_use` blocks in the content.